A designer at a furniture maker attached the wrong draft to a conversation with Claude and asks the company's administrator to get rid of that one file. The administrator doesn't want to wipe the whole conversation to do it.

Anthropic's Compliance API has an endpoint that targets a specific file:

```
DELETE /v1/compliance/apps/chats/files/{claude_file_id}
```

Delete file permanently deletes the file named by `claude_file_id`. It differs in scope from Delete chat, `DELETE /v1/compliance/apps/chats/{claude_chat_id}`, which removes a chat along with all associated messages and files.

Deleting a file is destructive and cannot be undone. The administrator can check that she has the right one by first sending a `GET` to the same path, which retrieves the file's metadata without downloading it.